On Dec 18, 2026, Anthropic's Claude changelog carried an entry titled "You can now enter PINs and API keys in a secure form." It announced that during a browser task, meaning work Claude does in a web browser, a user can type a PIN or an API key into a secure form. Before this option, the value would be pasted into the chat; with the form, the chat is no longer where these values have to go.